The merchant agent of Claude Commerce Agents (anthropics/commerce-agents) explains performance, maintains listings, acts on inventory and order alerts, prices and promotes, and drafts campaigns. Every write it makes is a staged change, which the host's approval surface applies. Its five flows are the skills in `merchant-agent/skills/`. A deployment implements `MerchantBackend` over its analytics, catalog, inventory, pricing and campaign systems to put the agent to work.